`list()` on `client.messages.batches` enumerates Claude Message Batches in the Anthropic Python SDK. Used as the iterable of a `for` loop, its return value auto-paginates, meaning the SDK continues through all pages without extra code. Each item is a batch object with attributes such as `id` and `processing_status`, which the loop below prints for every batch.

```python
for batch in client.messages.batches.list(limit=20):
    print(batch.id, batch.processing_status)
```